**What's the minimum a Ruby class needs before Claude's tool runner can treat it as a tool?**

It subclasses `Anthropic::BaseTool` and supplies three things. For the beta tool runner in Anthropic's Ruby SDK, `doc "..."` sets the tool's description, `input_schema` names the class that defines the expected parameters, and a `call(input)` method does the work when Claude invokes the tool.

```ruby
class ReverseTextInput < Anthropic::BaseModel
  required :text, String, doc: "The text to reverse"
end

class ReverseText < Anthropic::BaseTool
  doc "Reverse a piece of text"
  input_schema ReverseTextInput

  def call(input)
    input.text.reverse
  end
end
```

There's no JSON schema to write by hand. The Ruby SDK takes the `doc` text and the `input_schema` class and automatically converts them into the appropriate JSON schema format.